**Reusing AI diligence statements across projects**

AI diligence statements, which disclose AI's role in a piece of work and the author's responsibility for it, can share a consistent structure from one project to the next. Their content should be specific to each project. The right approach is a template that you fill in with project details: what AI did, what you reviewed, and what you changed. A generic statement that is copy-pasted and doesn't describe your actual process provides very little value.